`auth.type: "environment_variable"` marks a Claude Managed Agents vault credential as an API key that sandbox code picks up from an environment variable. Inside `auth`, `secret_name` names the variable and `secret_value` holds the real key. `networking` and the optional `injection_location` also belong inside `auth`, while `display_name` stays at the top level. Self-hosted sandboxes do not support this credential type.

```json
{
  "display_name": "Notion API key for sandbox",
  "auth": {
    "type": "environment_variable",
    "secret_name": "NOTION_API_KEY",
    "secret_value": "ntn_your-secret-here",
    "networking": {
      "type": "limited",
      "allowed_hosts": ["api.notion.com"]
    }
  }
}
```